"One user profile for your whole application" and "a customer's own bucket and key" are two Enterprise Frontier Safeguards (EFS) options that share a rule on Claude Platform on AWS and Claude Models on Google Cloud (Anthropic managed): talk to the Anthropic account team first. For the single-profile option, ask before any user profile exists. For the customer-owned bucket and key, get the steps from the team before the customer creates anything.